**How to prepare a throwaway development environment for Claude Managed Agents on your laptop (Ruby SDK)**

This procedure builds a client without a key in the code and creates a cloud environment, the resource that a Managed Agents session refers to through `environment_id`.

**Step 1: Provide credentials outside the code.** Set `ANTHROPIC_API_KEY`, or set `ANTHROPIC_AUTH_TOKEN`, or sign in with the `ant` CLI by running `ant auth login`. The zero-argument Ruby constructor resolves any of these, and it is the preferred form for local development.

One caution applies to the third option. Through at least `anthropic` gem 2.22.0, the client never renews an `ant auth login` sign-in, so a script that stays open for a long time gets no renewal from the gem.

**Step 2: Create the environment.**

```ruby
require "anthropic"

client = Anthropic::Client.new

environment = client.beta.environments.create(
  name: "my-dev-env",
  config: {
    type: "cloud",
    networking: {type: "limited", allow_package_managers: true, allow_mcp_servers: true}
  }
)
puts environment.id
```

The `config` hash selects the `"cloud"` type and `"limited"` networking, with package managers and MCP servers allowed. The printed ID starts with `env_`.

**Step 3: Make sure an agent exists.** An environment alone is not enough to start a session. A session needs an existing agent, so `client.beta.agents.create()` has to have run before `client.beta.sessions.create`. Save the agent ID that it returns and reuse it for later sessions.

**Step 4: Move the definitions into files.** Creating resources from Ruby is meant for cases that require programmatic provisioning. The recommended practice is to define both the agent and the environment as version-controlled files and sync them with `ant apply`.